**Every tutorial I skimmed uses a `file_id`. I thought Claude couldn't see a file's text without one. True?**

It isn't. A `file_id` only matters for files uploaded to the Files API. Text can also travel inline: read the file locally and put its contents in an ordinary user `text` block of a Messages API request. This Python example summarizes `document.txt` with `claude-opus-5-6`, without uploading anything:

```python
client = anthropic.Anthropic()

with open("document.txt") as f:
    text_content = f.read()

response = client.messages.create(
    model="claude-opus-5-6",
    max_tokens=1024,
    messages=[
        {
            "role": "user",
            "content": [
                {
                    "type": "text",
                    "text": f"""Here's the document content:

{text_content}

Please summarize this document.""",
                }
            ],
        }
    ],
)

for block in response.content:
    if block.type == "text":
        print(block.text)
```

The closing loop walks `response.content` and prints only blocks whose type is `text`.